The Modern Web Guidance plugin, listed in the Claude marketplace, covers two kinds of material for coding agents. The first is a set of 102 modern web features, spread across three areas: CSS & Layout, HTML & DOM, and JavaScript & APIs. The second is a set of 129 real-world developer use cases, which span accessibility, forms, performance and UI components.